**Finding the container Skill type after an SDK upgrade**

Code written for an older Claude SDK may refer to the container Skill reference in beta Messages as `BetaSkill`. That type was renamed in the releases of August 27, 2026, so projects moving to TypeScript 0.122.0, Java 2.59.0, C# 12.44.0, Go 1.68.0, Ruby 1.67.0, or Python 1.2.0 should update those references. The name to use in these versions is `BetaContainerSkill`.